**Does every tool need its own cache marker?**

No. Claude prompt caching works on prefixes, so a single breakpoint covers the tool it sits on and all tools listed earlier. To cache the full set in a Messages API request, mark only the last entry of `tools` with `"cache_control": {"type": "ephemeral"}`. With the Anthropic Python SDK, where `tools` is a list of tool definition dictionaries, that looks like this:

```python
client = anthropic.Anthropic()

tools[-1]["cache_control"] = {"type": "ephemeral"}

response = client.messages.create(
    model="claude-opus-5-6",
    max_tokens=1024,
    tools=tools,
    messages=[{"role": "user", "content": "What is the weather and time in New York?"}],
)
```